**Contents of a Claude-generated sales report**

The sales report that Claude creates from CRM (customer relationship management) data in Claude.ai is a document that is ready to download and edit. It includes an executive summary, data tables of key metrics with visual indicators, segment-by-segment breakdowns, trend analysis and actionable recommendations. In a Q4 example built from HubSpot data, the segments were Enterprise, Mid-Market and SMB, and the recommendations were for Q1.